Does your tool return a large amount of data that should be aggregated or filtered before Claude reads it? Does the job call tools one after another, or in a loop, where sampling the model between calls would spend tokens and time? Does a decision depend on an intermediate tool result? Each of these cases suits programmatic tool calling on the Claude API, which has Claude drive your tools from code in a code execution container.